**Why Claude returns with a security fix after it already answered**

In a Claude Code session, Claude may finish a reply and then continue with a follow-up that addresses a vulnerability in the code it just changed. The user can read what was found and how Claude resolved it in that same session. The original reply was not held back, since the check happened in the background and Claude was re-prompted only because issues turned up. This sequence comes from the end-of-turn review in the security-guidance plugin, which examines each turn's changes in a git repository.